A denylist drives the "still valid" flag in a pet-grooming booking platform's admin tool: a security sign-off counts unless its state is one of three known bad words. A reviewer asks what happens when a fourth word turns up.

It would be counted wrongly. In the Security posture results of the Claude Compliance API, a sign-off is an attestation, and its `state` says whether it is in effect. Only two values mean yes: `in_force` and `null`. The `null` state appears only on manual controls and means the same as `in_force`. `review_due`, `setting_changed` and `check_passing` mean no, and an unknown `state` must be read as not in effect too. An allowlist handles all of this, as in this TypeScript:

```typescript
const counts =
  control.attestation !== null &&
  (control.attestation.state === "in_force" ||
   control.attestation.state === null);
```

A `null` `attestation` object is a separate case from a `null` `state`.